**An agent that reads equipment photos and manuals, then returns a summary file: which feature is that?**

*We self-host Claude Managed Agents and I don't know the terminology yet.*

That's the Files API, in preview on self-hosted servers and off until you supply a file store. Your scenario touches all three jobs it is meant for. First, it gives an agent images or documents to read, such as the photos and manuals. Second, it lets the agent work on files inside its sandbox and return the results, such as the summary. Third, it supports reuse: upload a manual once, and any later message or session can point to it by its ID with no second upload.